The Claude Academy course "AI Fluency: Framework and Foundations" closes its concluding video with a caution about what AI can do. AI systems, it says, are powerful but not magical solutions. They are only as useful and as safe as people enable them to be, and people enable that usefulness and safety through thoughtful engagement with the systems.